Minutes before a meeting, a sales manager types "Who owns the Snowflake account?" and wants a name, not a page of background.

Common Room's account-research skill, in the partner-built Common Room plugin, sorts each request into one of five interaction patterns, and hers is a targeted question: Claude fetches only the relevant properties and answers in 1–3 sentences, not a brief. The other four work differently. A full overview ("Tell me about Datadog") fetches the full property set and produces a briefing. With sparse or missing data, Claude says what Common Room has, then goes to Prospector when there is no record or to web search when data is limited. Combined reasoning ("Is Stripe a good fit?") fetches the data and then reasons over it. A buying committee request ("Who are we missing at acme.io?") follows its own step.